**Q: My Claude Code runner exits right at start, complaining about its Agent Proxy URL. I put a username and password in the URL and also pass `--proxy-authorization-file`. How else would it authenticate?**

Both of those conflict with the rules for a self-hosted Agent Proxy URL. The URL, which the `spawn-runner` hook or the runner's image passes, must start with `https://` and omit any user name or password. It also can't be combined with `--proxy-authorization-command` or `--proxy-authorization-file`. Correct the URL in the hook or image, remove whichever of those flags you pass, and confirm that the runner meets the runner requirements for the Agent Proxy.